**Q: "OpenTelemetry tracing is on" is blocking Code Mode in Claude Code. Do I have to give up traces?**

Only if you can't update. To keep traces on, update Claude Code to a version that meets Code Mode's telemetry settings requirement.

Staying on your current version means going without traces. If you can accept that, unset all three of these variables:

```bash
unset CLAUDE_CODE_ENHANCED_TELEMETRY_BETA
unset ENABLE_ENHANCED_TELEMETRY_BETA
unset ENABLE_BETA_TRACING_DETAILED
```

Then start a new session. Code Mode is the experimental feature in which Claude writes JavaScript that makes several tool calls in one step. Read the reason carefully, because `OpenTelemetry tracing is on` is distinct from `OpenTelemetry is on`, which has a different set of variables to unset.